**Finding the region and the model in a hand-built Bedrock request**

Someone scanning the JSON body of a raw call to Claude on Amazon Bedrock's US regional endpoint finds neither a region nor a model name:

```json
{
  "anthropic_version": "bedrock-2023-05-31",
  "max_tokens": 1024,
  "messages": [{"role": "user", "content": "Hello, world"}]
}
```

Both values live outside the body. The region is written in the host and repeated in the cURL signing scope, `--aws-sigv4 "aws:amz:us-west-2:bedrock"`, and the model ID is a path segment of `https://bedrock-runtime.us-west-2.amazonaws.com/model/us.anthropic.claude-opus-5-6/invoke`. This URL is the InvokeModel API of the `bedrock-runtime` endpoint.